`ANTHROPIC_SESSION_ID` holds the session that a claimed work item represents in self-hosted Claude Managed Agents (beta). Its companion, `ANTHROPIC_WORK_ID`, holds the claimed work item itself. The `ant` CLI poller, `ant beta:worker poll`, sets both for the `--on-work` script that it calls for each item, so the script can use them directly:

```bash
echo "session=$ANTHROPIC_SESSION_ID work=$ANTHROPIC_WORK_ID"
```